Holding a zero data retention (ZDR) arrangement with Anthropic covers only the features and products that are eligible for it. Standard Messages API calls to `/v1/messages` qualify, for example. Someone who moves from those API calls to working with Claude in a spreadsheet should not assume that the arrangement follows: Claude for Excel does not currently support ZDR.